**Approving calls in a Claude Code session that denies prompts**

Three things can clear a tool call in a Claude Code session configured to refuse rather than ask: a matching allow rule, the active permission mode, and the classifier used by `auto` mode. For calls that none of these approve and that would normally prompt, a `PermissionRequest` hook can supply the answer in most cases. This behavior comes with `permissions.denyInsteadOfPrompting` set to `true`, a key available from v2.1.319.